Marek, a DevOps engineer in an `eu-*` region, finds one Claude Code model going to an inference profile that doesn't begin with `eu.` and wants to know how it was chosen.

On the Amazon Bedrock Invoke API, the preferred prefix comes from the AWS region or from `ANTHROPIC_BEDROCK_REGION_PREFIX`. When Claude Code can list the inference profiles in the account, it resolves each model in three steps:

1. It takes the profile with the preferred prefix.
2. If the model has no profile under that prefix, it takes any matching profile.
3. If nothing matches at all, it uses the built-in model ID with the preferred prefix.

Marek's model landed on step two. Step three makes no availability check of its own, although the startup model checks, which test account access at launch, still cover the session's default models.